**How far a secret spreads when an MCP server ships in a Claude Desktop plugin**

Every device that installs the plugin, plus every SSH host on which a user starts a remote session: that is the reach of a secret packaged with an MCP server in a Claude Desktop plugin. It applies to a secret in the plugin's `.mcp.json` file. One kept in the plugin's `hooks` directory can end up on those devices and hosts as well.